Azure MCP Server, a plugin in the Claude marketplace on claude.com, is an implementation of the MCP specification, the Model Context Protocol document that its listing links at modelcontextprotocol.io. According to the listing, the server implements that specification "to create a seamless connection between AI agents and Azure services."